**What to have ready before building an MCP client in Kotlin**

To follow the Kotlin version of the Model Context Protocol (MCP) tutorial "Build an MCP client", which produces an LLM-powered chatbot that connects to MCP servers, a developer first gathers a few things. The chatbot uses Claude, which takes an Anthropic API key. Building the project takes both `gradle` and `java` on the machine. To confirm that Java is installed, run the check below; the Java Development Kit has to be JDK 17 or higher.

```bash
java --version
```